Guests in a Slack channel, or sharing it with another workspace or organization, keep that channel from getting the on-call's connections, repositories, and skills by default. Claude also does no work where the organization has turned a channel off or blocked it by name. Without those obstacles, the default is that the access arrives once Claude is in the channel. These rules apply to channels matching the channel-name prefix of Claude Tag on-call, Claude's incident-response feature on the Team and Enterprise plans.